The CMS Coverage connector in Claude can be used for policy monitoring. Compliance officers and healthcare administrators use it to follow Medicare Part B coverage changes that affect their practice or organization, including recent updates to Local Coverage Determinations (LCDs), new National Coverage Determinations (NCDs) and proposed LCDs. One sample prompt is "What Medicare coverage policies have changed in the last 30 days?" Another is "Show me recent LCD updates for my Medicare contractor".